An architecture diagram at a solar-panel installer shows the vendor's cloud holding all storage for its Claude-based proposal generator, with no work assigned to the installer's own staff. The developer who drew it assumed that a vendor's product means vendor-run safeguards.

With Enterprise Frontier Safeguards (EFS, in beta) through a vendor, the diagram needs three corrections:

- **Storage:** the installer, as the customer company, holds its own bucket and key. The vendor helps to set them up.
- **Review:** the installer's team reviews each Safety Case, so someone on staff has to own that job.
- **Coverage:** Enterprise Data Controls doesn't cover requests sent through a vendor, so it can't be drawn over this traffic.

These requests get EFS only when Anthropic approves the installer and the vendor supports EFS.